# Worked Example: Sizing and Pacing a 720p Frame for the Zoom Video SDK

The "Send Raw Video" example for Windows, part of the Zoom plugin in Anthropic's knowledge-work-plugins repository, states that raw video must be planar YUV420 (I420) rather than RGB, at 90p, 180p, 360p, 720p or 1080p, and at no more than 30 fps. The figures below take a 1280x720 frame at 30 fps.

**Buffers.** An I420 frame has a Y plane for brightness and U and V planes for color. Y takes one byte per pixel, so 1280 × 720 = 921,600 bytes. U and V each cover half the width and half the height, 640 × 360, which is 230,400 bytes apiece, a quarter of Y. The example allocates three separate buffers:

```cpp
size_t ySize = m_width * m_height;
size_t uvSize = ySize / 4;

char* yBuffer = new char[ySize];
char* uBuffer = new char[uvSize];
char* vBuffer = new char[uvSize];
```

**Sending.** The three buffers go to `sendVideoFrame` on the stored sender, followed by width, height, `ySize` and a rotation of `0`. The call returns a `ZoomVideoSDKErrors` value, and anything other than `ZoomVideoSDKErrors_Success` is printed as an error.

**Timing.** The frame interval is `1000 / m_fps` milliseconds, which integer division makes 33 ms at 30 fps. Each pass is timed with `std::chrono::steady_clock`:

```cpp
auto elapsed = std::chrono::steady_clock::now() - startTime;
auto sleepTime = frameInterval - elapsed;
if (sleepTime.count() > 0) {
    std::this_thread::sleep_for(sleepTime);
}
```

A frame that takes 10 ms to generate and send is followed by a 23 ms sleep. One that takes 40 ms gets no sleep. The loop continues as long as the sending flag stays true and the sender is not null.